Each new language market of a podcast-transcript search tool gets its own workspace on Claude Platform on AWS, and a build job is supposed to set these up unattended. The developer needs the permissions document for that job's role, and the role has no reason to call a model.

The provisioning-automation pattern is one Allow statement with five workspace actions:

```json
{
  "Version": "2012-10-17",
  "Statement": [
    {
      "Effect": "Allow",
      "Action": [
        "aws-external-anthropic:CreateWorkspace",
        "aws-external-anthropic:GetWorkspace",
        "aws-external-anthropic:ListWorkspaces",
        "aws-external-anthropic:UpdateWorkspace",
        "aws-external-anthropic:ArchiveWorkspace"
      ],
      "Resource": "*"
    }
  ]
}
```

Attached to the CI/CD role, this IAM policy covers creating, reading, listing, updating and archiving workspaces, and it includes no inference permissions. The `"*"` resource is deliberate. `CreateWorkspace` and `ListWorkspaces` operate at the account level, so naming a workspace ARN for those two actions has no effect.